An owner of a bicycle repair and fleet-service shop used to chase invoices from PayPal alone. After adding Zoho Books and Stripe, he asks whether his reliable courier client will suddenly be treated like the delivery company that pays late every month.

The invoice-chase skill in Anthropic's Small Business plugin lists this among the things that stay fixed when more invoice sources are added: "Good payers get gentle, repeat-late payers get firm, and the scoring is unchanged." Extra sources bring more invoices into scope, but they do not alter how customers are scored. Firmness is decided by the skill's `tone-matching.md` file, based on each customer's payment history.

In his shop, the courier with a good record would get a gentle reminder and the repeat-late delivery company a firm one, by the same scoring as before.